**Post-incident review: a "concise mode" toggle on the Claude API**

*Background.* A team runs a chat assistant built on the Claude API's TypeScript SDK. It added a toggle that shortens answers partway through a conversation. The first design rewrote the top-level `system` prompt whenever the toggle changed. The team dropped it, because editing `system` changes the cached prefix (the opening part of a request that prompt caching reuses). The second design appended the instruction to `messages` as a mid-conversation system message, `{ role: "system", content: "..." }`, which leaves the prefix intact while the instruction keeps operator authority.

*What happened.* In one environment, every request with the toggle enabled came back as a 400 with the text `role 'system' is not supported on this model`. That environment was configured with a different model. The error has a specific meaning: `messages` contains a `role: "system"` entry, and the selected model does not support mid-conversation system messages. The feature is available on some models only.

*Further findings.* Reading the code turned up two invalid orderings that were independent of the model:

- With the toggle already on at the start of a chat, the system entry became `messages[0]`. A system entry cannot be first. It has to follow a user message, or an `assistant` message that ends in server-tool use.
- With the toggle flipped between turns, the code pushed the system entry first and the new user message second. Only an `assistant` turn may follow a system entry, unless the entry is the last item.

*Changes.* The toggle now appends a system entry only for models known to support the feature. The entry is added after the user's newest message, so the array ends with `user` and then `system`. An instruction known before the first turn goes in the top-level `system` field.